**I was planning to key a map on the group's name from Anthropic's Terraform provider, since I assume RBAC group names have to be unique. Is that safe?**

That assumption is mistaken. In the `anthropic_beta_rbac_group` data source of the Anthropic Terraform provider, `name` is a read-only String giving the name of the RBAC (role-based access control) Group, and it is documented as "Not uniqueness-enforced." Two groups could therefore carry the same name, and a map keyed on `name` could collide. The data source also exposes a read-only `id` attribute, a String containing the ID of the RBAC Group, which is the same kind of value that you pass in as the required `rbac_group_id` argument.